**Q: We run three workloads on the Claude API and all of them need to be faster. Can one big eval run cover every latency option against every other option?**

No. A full cross, where each lever (a change that might cut the wait) is paired with every other lever, is unaffordable on any real eval. The measured search avoids that cost by going in stages: agree a plan, run the baseline, measure caching, sweep model, effort and thinking, try the remaining changes, pick two results, work out each change's share, and re-run. Later stages build on the best results of earlier ones, so most pairings never need to run. The stages apply per workload, so your three workloads each get their own search.